**Handing a Claude Haiku 5.5 conversation to a partner company's account**

*Long story short: we start conversations with Claude Haiku 5.5, and a partner wants to continue them on their own, unrelated account. We planned to export the full history, thinking blocks and all. Will that part carry over?*

The thinking blocks won't. Thinking blocks are the parts of a response that hold the model's thinking, and those produced by Claude Haiku 5.5 are tied to their origin. They work in the account that produced them, and they work in an account linked to that one. They work nowhere else.

Because your partner's account is neither the originating account nor linked to it, plan the handoff without relying on those blocks.